**`updated_at[gte]` and `updated_at[gt]`: the starting time**

`updated_at[gte]` and `updated_at[gt]` are parameters of the Admin API's `GET /v1/organizations/academy/enrollments` that set the time from which Claude Academy enrollments are read. Either one needs `order_by=updated_at`, and the value must be a time that includes a time zone.

```
GET /v1/organizations/academy/enrollments?order_by=updated_at&updated_at[gte]=2026-10-08T18:04:10Z
```

The boundary is loose on the early side: results can include enrollments whose last change happened slightly before the time given.